An application that gives the Claude Messages API a schema, through an output format or a strict tool, needs a path for output that fails to match it. Such a response should be thrown away, and any tool calls in it must not be executed. The API marks the case in the response's `stop_reason` field with the value `"schema_enforcement_failed"`, so checking that field before running tools catches it.